In the 3-statement-model skill from Anthropic's financial-services repository, the working capital checks tie accounts receivable (AR), inventory and accounts payable (AP) to the balance sheet. They also test days sales outstanding (DSO), days inventory outstanding (DIO) and days payable outstanding (DPO) for reasonableness, flagging any that fall outside normal ranges. The debt schedule checks tie total debt, meaning current plus long-term debt, to the balance sheet and tie the interest calculation to the income statement.